**Q: I already have a working `messages.create` call to Claude on Vertex AI in Python. What's the smallest change that gets me the response in pieces as it's generated?**

Add `stream=True` to the call, then loop over what it returns. In the Python SDK, this enables basic streaming, where Claude sends a series of events instead of one complete reply:

```python
stream = client.messages.create(
    model=model,
    max_tokens=1000,
    messages=messages,
    stream=True
)

for event in stream:
    print(event)
```

Here `client` is your existing SDK client, `model` holds the model name, and `messages` is your list of conversation messages. The loop prints every event in the stream, including the ones that only mark starts and stops. The generated text is in the ContentBlockDelta events.